It is Sofia's first week on call at a travel company. One new release never comes up, and a different app appears to be running but nothing can connect to it.

The troubleshooting guide in the example Kubernetes Operations skill (enterprise-devops sample, plugin-dev advanced plugin example, anthropics/claude-plugins-official) lists a check, a symptom and a fix for each. For pods not starting, she runs:

```bash
kubectl describe pod <name>
```

She looks for image pull errors or resource constraints, then verifies the image name or increases resources.

For a service that is not reachable, she runs:

```bash
kubectl get svc
kubectl get endpoints
```

Here the signs are no endpoints or a wrong selector, and the fix is to verify that the pod labels match the service selector.